**Q: If a runner my hook launched dies before it registers, should my platform relaunch it? This is for Claude Code on-demand runners.**

Don't retry the workload. The `spawn-runner` hook, which the orchestrator runs for each spawn request, follows a strict rule: one order ID (`CLAUDE_RUNNER_ORDER_ID`) means at most one created workload.

Anthropic handles recovery. If the runner never registers, Anthropic re-requests the spawn with a fresh order ID after `--expected-spawn-seconds`, and your hook runs again for that new request. Set that value to at least your p99 time from spawn request to runner registration, since the work order the runner registers with expires at that point. Claude Code self-hosted environments are in public beta on Team and Enterprise plans.